**Retrieving, computing and discovering: four tools of the Claude API**

Four tools on Claude Platform extend Claude in three directions: toward live information, toward running code, and toward other tools.

Live information comes from two tools. With the web search tool, Claude runs searches on the web and cites what comes back. With the web fetch tool, Claude opens particular URLs and reads what they contain, so that current web content becomes part of the context it reasons over.

Computation belongs to the code execution tool. It runs code in two languages, Python and Bash, inside a sandboxed container. Its purposes are analyzing data, generating files, and iterating on solutions, which means running code, examining the outcome and revising it.

Discovery is the role of the tool search tool. What this tool finds is other tools: Claude uses it to discover them and load them on demand, at the point where a task calls for them. Its name resembles that of web search, but the two look for different things. Web search looks across the web for results to cite, and tool search looks for tools to load.

These capabilities sometimes depend on one another. The `_20260209` and later versions of web search and web fetch use code execution internally to apply dynamic filters to search results. A developer does not have to add a `code_execution` tool for that, because the API provisions code execution automatically when dynamic filtering runs. A request that does include one alongside those web tool versions must use `code_execution_20260120` or later, since the API rejects older versions.